**The four scripts of the PDF form filling workflow**

`analyze_form.py`, `validate_fields.py`, `fill_form.py` and `verify_output.py` are the scripts in an example Agent Skill workflow for filling PDF forms. The Skill's steps spell out the exact command for each one:

```bash
python scripts/analyze_form.py input.pdf
python scripts/validate_fields.py fields.json
python scripts/fill_form.py input.pdf fields.json output.pdf
python scripts/verify_output.py output.pdf
```

The first command extracts form fields and their locations into `fields.json`. Claude edits that file to add values before running the second command, and any validation errors must be fixed before continuing. A failed verification returns the workflow to the field-mapping step, where `fields.json` is edited.